# How channels bring outside events into Claude Code

A channel in Claude Code is an MCP (Model Context Protocol) server that pushes events into a session that is already running. The events can be CI results, chat messages, alerts, webhooks or monitoring signals, and they let Claude respond while the developer is away from the terminal. Channels are in research preview. They need Anthropic authentication through claude.ai or a Console API key, and they need feature-flag fetching left on. They aren't offered on Amazon Bedrock, Google Cloud's Agent Platform or Microsoft Foundry, and Team and Enterprise organizations have to enable them explicitly.

## Where the event lands

Some integrations start a fresh cloud session for an event, and others sit idle until they are polled. A channel does neither: it delivers the event to the session the user has open. Delivery therefore depends on that session. Events arrive only while it is open, so an always-on arrangement means running Claude in a background process or a persistent terminal.

## Replies

A channel can work in both directions, like a chat bridge. Claude reads the incoming event and answers through the same channel. The terminal displays only part of this exchange:

- It shows the inbound message.
- It shows the tool call and a confirmation such as "sent".
- It doesn't show the reply text, which appears on the other platform.

## Packaging

Channels are installed as plugins, and each user configures one with their own credentials. The research preview includes Telegram, Discord and iMessage. All of these plugins require [Bun](https://bun.sh).